The **Resolves to** line on a tunnel's MCP server card shows the address built from your inputs in the Claude Console's Create session dialog box for Claude Managed Agents. It joins three parts: the **Subdomain** field, holding the subdomain that your proxy's `routes` map sends to the MCP server; the tunnel domain; and the **Path** field, holding the path the server expects. Entering `wiki` and `mcp` yields `https://wiki.abcd1234.tunnel.anthropic.com/mcp`. MCP tunnels on Claude Platform are in research preview.